**Worked example: mapping a livestreamed meeting's needs to Zoom endpoints**

A developer is building a control panel for a Zoom meeting that will be livestreamed. The panel has four requirements, and each maps to operations in the Zoom Meetings API, as listed in the Zoom plugin's REST API reference in anthropics/knowledge-work-plugins. The base URL is `https://api.zoom.us/v2`.

The first requirement is to show and edit the stream. `GET /meetings/{meetingId}/livestream` reads livestream details (`getMeetingLiveStreamDetails`), and `PATCH` on that path updates the livestream (`meetingLiveStreamUpdate`). A status button calls `PATCH /meetings/{meetingId}/livestream/status` (`meetingLiveStreamStatusUpdate`).

Next, the panel needs a join token for live streaming, which `GET /meetings/{meetingId}/jointoken/live_streaming` returns (`meetingLiveStreamingJoinToken`). Two similar paths serve other purposes: `GET /meetings/{meetingId}/jointoken/local_recording` gives the join token for local recording (`meetingLocalRecordingJoinToken`), and `GET /meetings/{meetingId}/token` gets the meeting's token (`meetingToken`).

Third, the host wants to add or remove a meeting app. Both actions use `/meetings/{meetingId}/open_apps`, with `POST` to add (`meetingAppAdd`) and `DELETE` to delete (`meetingAppDelete`).

The last requirement covers controls and chat while the meeting runs, and here the prefix changes to `/live_meetings`:

```
PATCH  /live_meetings/{meetingId}/events
PATCH  /live_meetings/{meetingId}/chat/messages/{messageId}
DELETE /live_meetings/{meetingId}/chat/messages/{messageId}
```

These perform in-meeting controls (`inMeetingControl`), update a live meeting message (`updateMeetingChatMessageById`) and delete one (`deleteMeetingChatMessageById`). The livestream and app operations stay under `/meetings`, so the panel uses both prefixes.